Replacement nodes at a mapping software company can't run gVisor or Kata, so a working agent deployment on Amazon EKS has to change to ordinary containers. Some analysts still have sessions open that process elevation tiles.

An existing install of self-hosted Claude Managed Agents switches to `runc`, the standard container runtime, through a chart upgrade. Once the sandbox nodes are reserved, the `runc` RuntimeClass is applied and `cma-values.yaml` names it, the operator runs this from the top directory of the archive for the server's release:

```bash
helm upgrade cma kubernetes/chart --namespace cma -f cma-values.yaml --wait
```

Timing matters on Amazon EKS, where this step removes the `gvisor` class. The operator waits until the analysts are finished with the sessions that use it. After the switch, agents' commands share the node's kernel, and a kernel flaw can give an agent control of the node and every pod on it.